Meridian Connector for QuickBooks gives Claude reporting tools in addition to its tools for creating and deleting records in QuickBooks Online. The reporting tools on its Claude marketplace listing include `fetch_quickbooks_report`, `get_aged_payables`, `get_aged_receivables` and `get_balance_sheet`. Three of these are named for a particular report, while `fetch_quickbooks_report` carries a general name.